**Is our Linked billing app dead now that its operator is archived?**

*Nothing bills, new customers can't finish linking, and the Console says that the service account no longer exists. Do we start over?*

No, the app can stay. Those symptoms are expected in Linked billing (beta) once the operator service account, the only account that can bill your linked customers, is archived. Nothing can bill as your app, and `auth.claude.com` refuses every code exchange, which is the last step of linking. Both last until the app has a new operator service account.

The Claude Console also displays a **Delete app** button, but you don't need to delete the app. Recovery means unlinking customers in the Console, selecting a new service account, and having each customer link again. If the default workspace is archived too, contact Anthropic support.